**Q: We run ads on Meta, TikTok and Bing, and our store is on Shopify. I've been told that the Funnel plugin for Claude handles all four. True?**

Yes, all four appear by name in Funnel's listing in the Claude marketplace. The platforms that it names are Google Ads, Facebook Ads (Meta), TikTok Ads, LinkedIn Ads, Google Analytics, Microsoft Advertising (Bing Ads), Shopify and HubSpot. Your Meta advertising falls under Facebook Ads, and your Bing advertising falls under Microsoft Advertising. Beyond those eight, the listing says that Funnel covers "600+ other platforms", which it does not name one by one. Funnel is a cross-channel marketing analytics plugin, and the listing describes these platforms as covered by one integration.